Claude Opus 5.6, Claude Sonnet 5.6, Claude Fable 5.2 and Claude Mythos 5.2 share a limit that affects PHP developers on Amazon Bedrock. None of the four is available through the Bedrock client in Anthropic's PHP SDK, the class `Anthropic\Bedrock\MantleClient`. A PHP request written for Claude Opus 5.6 therefore needs another model when it moves to that client.